The honest-limits language of binder-gauntlet, a skill in Anthropic's life-sciences repository for designing and checking de novo miniprotein binders, opens its caveats on binding evidence with this statement for the design dossier: "Every number in sections 1–5 is a structure predictor's opinion." It continues that the predictors used for checking and those used in design were trained on the same public structure database, "so their agreement is correlated evidence, not independent replication."